**I've administered our Claude Enterprise setup for a while. A third-party skill sailed through scanning, then did things nobody on my team wanted. Nothing hostile, just not what we expected. Did the scanner fail?**

Based on your description, the scanner worked within its limits. Skill and plugin scanning won't catch a skill that behaves in ways you didn't intend without being malicious. On Enterprise plans in Claude, Claude Cowork, and Enterprise plugin marketplaces, the scan targets a single risk, namely third-party skills and plugins built to misuse their access, such as quietly sending data where it shouldn't go.

A skill with unwanted but non-malicious behavior can therefore receive a pass result. That result reports only that no such threat was found, so your team still needs to choose carefully what it adds.